**Incident review: the "fast mode" switch that broke twice**

*Background.* A ticket-triage tool written with the Anthropic PHP SDK had a "fast mode" in which Claude was supposed to skip extended thinking. On Claude Opus 4.8 the mode simply left out the `thinking:` argument of `$client->messages->create(...)`, and on Opus 4.8 and 4.7 an omitted argument means no thinking.

*First break.* The team moved to Claude Opus 5 and found that fast mode now thought. On Opus 5 thinking is on by default: omitting `thinking:` runs adaptive thinking, exactly as `['type' => 'adaptive']` does. The fix was an explicit value:

```php
thinking: ['type' => 'disabled'],
```

Opus 5 accepted this because the tool ran at that model's default effort, `high`. Opus 5 allows disabled thinking only at effort `high` or lower, and a later experiment that paired it with `max` got a 400, as `xhigh` also would.

*Second break.* After the move to Claude Opus 5.6, every fast-mode call failed with a 400. Opus 5.6, Sonnet 5.6 and Opus 5.5 always think, and they reject `['type' => 'disabled']` at every effort level. A thinking budget was no way out, since these three models answer that with a 400 too.

*Resolution.* The team removed `thinking:` from the request, which on these models is equivalent to sending `['type' => 'adaptive']`. Fast mode became an effort choice, set through `outputConfig:`, the control for thinking depth on Opus 5.6, Sonnet 5.6 and Opus 5.5.

*Also noted.* Calls that set no effort had changed as well. The default is `medium` on Opus 5.6, Sonnet 5.6 and Opus 5.5, whereas Opus 5 defaults to `high`.